**Remote sessions that go through a middle machine**

Lena's firmware team reaches its build server by hopping through a gateway machine. The build server was approved for SSH sessions in Claude Desktop, yet after an update the team's sessions were no longer permitted.

The missing piece is the jump host, the intermediate machine that an SSH connection passes through. From Claude Desktop v3.1623.0 (2026-10-20), the managed configuration key `sshHostAllowlist`, which is in beta, required a session's jump hosts to be on the list too. The rule covers jump hosts set with `ProxyJump`, or with a `ProxyCommand` written in this form:

```
ssh -W %h:%p host
```

Jump hosts are listed by `HostName`. Lena looks up the gateway machine's `HostName` in the team's SSH configuration and asks the administrator to add that value to `sshHostAllowlist` beside the build server.